**Keeping a small terminal or browser in view**

To keep an eye on a pane in Claude Desktop's Code tab without giving it full space, you can shrink it. Four panes support this: a side chat, the iOS Simulator, the Browser, and the Terminal, though the Browser can't be shrunk this way in cloud sessions. You need v4.0.0 or later of Claude Desktop, and third-party provider users need v5.11492.0 or later. The small version's header offers **Expand** for full size and a close button next to it. The header button that shrinks a pane is **Minimize**.